**Keeping PagerDuty out of some Claude Tag channels**

An admin may want Claude to reach PagerDuty only in a private incident channel, which is the advice when the key is read-write. Timing matters here, and the question of where the new connector applies has to be settled ahead of saving. Otherwise the default takes effect: saving a service's first credential from the **Claude's connectors** tab immediately enables it across all workspaces and channels in Claude Tag.